**`BetaDialogDismissed`: three lines, then a count**

`BetaDialogDismissed` is the state report entry for a native dialog that your browser driver dismissed, in the beta browser toolset of the Python and TypeScript SDKs. The SDK turns these entries into text placed outside the `browser_state` block. Each of the first three dialogs gets its own line, and any further dialogs are given only as a count. Local paths in a dialog's message aren't hidden by the SDK.